**Claude Sheets and Claude Whiteboards**

Claude Sheets is a spreadsheet with formulas that a user, their team and Claude edit together. Claude Whiteboards is a shared board where the same group maps out ideas together. Both are in beta on paid plans. They are kinds of artifact, the work products that Claude makes in a conversation and opens beside the chat, and on an Enterprise plan an organization Owner chooses which kinds are on.